A file's content and a file's metadata are fetched through different paths in the Anthropic Python SDK. The metadata sits at GET `/v1/files/{file_id}` and arrives as a `FileMetadata` object, by way of `client.files.retrieve_metadata`. The content needs the `/content` suffix, GET `/v1/files/{file_id}/content`, and arrives as a `BinaryAPIResponse`, by way of `client.files.download`.

```python
file_info = client.files.retrieve_metadata(file_id)  # GET /v1/files/{file_id}
file_body = client.files.download(file_id)           # GET /v1/files/{file_id}/content
```